`/find-traffic-drop` and `/seo-report` are slash commands in the Windsor.ai for Organic Traffic plugin for Claude. Running `/find-traffic-drop` finds the pages, queries or channel behind a drop in organic clicks or sessions. Running `/seo-report` produces an organic search report from Google Search Console, with top queries and pages, movers, branded share, and pages that have high impressions and low CTR (click-through rate).